**Q: Quick way to prove that my MCP server rejects bad tokens? It's used by a self-hosted Claude Managed Agents deployment.**

Run two negative tests on the access tokens that the deployment obtains through workload authorization grants (JWTs that it signs and trades at your OAuth authorization server).

1. Take a working token, swap two letters near its end, and send it to the MCP server.
2. Send a valid token that was issued for another audience.

Each request must get `401`. The first test shows that the server refuses an altered token, and the second shows that it checks the audience. The deployment operator's own tests try only the authorization server's `agent_id` and `scope` checks, so they don't cover these cases.